**Skipping duplicate and out-of-date Zoom webhook events**

For 86400 seconds, a record of each handled Zoom webhook is kept so that a repeat can be ignored. The record's key joins the event name, `event_ts` and the meeting object's `uuid`, falling back to its `id`. An event whose `event_ts` is earlier than the meeting's stored `lastEventTs` is saved as `{ stale: true }` and leaves the state untouched, while an applied event ends with:

```ts
await dedupe.put(dedupeKey, { ok: true }, 86400);
```

Both safeguards belong to `projectEvent` in the partner-built Zoom plugin's distributed meeting reference in anthropics/knowledge-work-plugins.